**Getting a draft PR for every issue on a list**

When several independent issues need fixes and you want a separate draft pull request for each, a single Slack message can start all of them. In the channel thread that holds the list, write:

```text
@Claude for each of these issues, start a new thread in this channel and fix it there. Open a draft PR in each, and post the links here when the threads are up.
```

This is the Claude Tag prompt for fanning out work, meaning one new thread per task, and you can adapt its words to your own list.